**Bringing your own sandboxed runtime to Managed Agents on Kubernetes**

Clusters outside Google's GKE, Amazon's EKS and Azure's AKS can still host self-hosted Claude Managed Agents if they supply three things: a RuntimeClass for gVisor or another sandboxed runtime, enforcement of NetworkPolicy by the network plugin, and the upstream Agent Sandbox controller together with its extensions. A good starting point is the release archive's `kubernetes/chart/examples/` folder, where every kind of cluster has a complete values file. In your `cma-values.yaml`, write the RuntimeClass's name in `runtimeClass.name` and set `platform: generic`.